**Want Claude audit events in the same format as our other security data. Options?**

Vega does this. Its integration ingests your organization's activity feed from the Claude Compliance API and normalizes it to a common security schema. The activity feed is the record of events such as admin actions; on Claude Enterprise it covers user logins, admin actions, and configuration changes.

Once the events share a schema with the rest of your security telemetry, your team can search Claude audit events, build detections on them, raise alerts, and investigate them side by side with everything else in Vega. The Compliance API itself is available to Claude Enterprise plans and Claude Platform customers.